Boat owners using a marina management app ask its agent for tide tables and fuel prices. The tide service answers on ordinary `https` and `http` URLs, while the fuel supplier's API listens on port 8443. The developer wants the agent's sandbox to reach both.

On a self-hosted Claude Managed Agents server, sandboxes reach public hosts through the egress gateway, and `egress.allowed_hostnames` (environment variable `CMA_EGRESS__ALLOWED_HOSTNAMES`) lists those hosts. It has no default, and each entry is an exact hostname.

The tide service needs only its bare name. An entry like `tides.example.com` allows port 443 for `https` URLs and port 80 for `http` URLs. The fuel supplier needs its port spelled out: `api.example.com:8443` opens 8443 and no other port on that host.

Set this list only together with `egress.gateway_enabled: true`. Otherwise the server doesn't start.